**How can I tell whether a rate-limited thread in a Claude Managed Agents workflow run is still alive?**

Read `retry_status.type` on the error. A workflow run's agents work in session threads (dynamic workflows is in beta), and a thread's own stream can get a `session.error` when one of its model requests is rate limited or the model is overloaded. The error's type is `model_rate_limited_error` or `model_overloaded_error`, and the same check applies to both:

| `retry_status.type` | Meaning |
| --- | --- |
| `retrying` | The server is retrying the request, and the thread is still working. |
| `exhausted` | The thread has failed. |

After `exhausted`, the whole run ends with `program_error` if the workflow lets that failure end it.